**What to set up before asking Claude for personas**

For Claude to find patterns that run across research, CRM records and support conversations, it has to be able to read all of them. That means uploading research files, for example a PDF of customer interview transcripts and a file of survey responses. It also means turning on access to the company's CRM (HubSpot is one example) and to its customer service data (Intercom is one example). These uploads and tool connections are the required context for a customer persona task in Claude.